**I'm putting together an admin screen that shows each user's stored logins in Claude Managed Agents. Will one request return everything, and in what order?**

Plan for several requests. Listing vaults, or listing credentials, returns paginated results in Claude Managed Agents (beta), so your screen has to step through the pages. A vault is the collection of third-party credentials tied to one end user. The sort order is newest first, which puts recently created records at the top.

By default the results cover only records that have not been archived. If the screen should also show retired vaults or credentials, pass `include_archived=true` on the list request. Deleted records never appear, with or without that parameter, because deletion does not retain them.